**Q: Must every message to Claude Tag start with @Claude? I've been typing it on each follow-up in our DM.**

You can drop it there. In a direct message (DM) with Claude Tag, the @-mention is optional, so a follow-up works with or without it.

Suppose Claude already posts meeting prep notes in your DM each morning. You can send further requests in that same DM as plain messages: ask for a Monday list of deadlines and threads at risk, request a Friday recap to forward, have Claude block time on your calendar (this needs your calendar connector on your Claude account), or ask which routines you have set up.